What a Developer API key may do in a workspace follows its owner's role there. Take a person whose role in the targeted workspace is Workspace Billing. A Messages request with their key and that workspace's ID in the `anthropic-workspace-id` header is refused, and the outcome is identical for Workspace User. The Claude API reports the refusal with wording like `The account linked to this API key does not have permission for this endpoint.`, under status 403 and error type `permission_error`.